Running payroll from inside Claude is possible, but only for eligible customers. A person who connects an account in order to query payroll and people data should therefore not assume that payroll runs come with it, since eligibility is a condition for that action. The capability belongs to the Gusto plugin in the Claude marketplace, whose tool list includes `run_payroll`.